To send a Messages API request to the second model in Anthropic's Claude 5.5 family, a developer sets the request's model to this identifier:

```
claude-sonnet-5-5
```

That string selects Claude Sonnet 5.5, the model Anthropic describes as a faster, lower-cost complement to Claude Opus 5.5. The identifier is all lowercase, with hyphens separating its four parts: `claude`, `sonnet`, `5` and `5`.